A greenhouse-automation vendor's backend lead starts writing SQL to put the agent database back into last month's shape, hoping to undo an upgrade by hand. The deployment is self-hosted Claude Managed Agents, and there an upgrade's database migration can't be reversed.

The way back depends on whether the old release, the one that ran before the upgrade, can run on the migrated database. There are two rollback methods:

- **Redeploy the old release.** This fits when the old release accepts the migrated database. Every record is kept.
- **Restore the database backup.** This is for when the old release refuses the migrated database. Everything written since the backup started is lost.

For the vendor, a restore would discard all records written after the backup began, while a redeploy would keep them, provided the old release accepts the database.